**My Claude Code mod calls `$.ui.open` and the code definitely runs, but no pane ever shows up. Where do I look?**

Look at what the call returns. The result of `$.ui.open` has an `isPlaced` field, and when it's `false`, the beginning of the `reason` field explains why the pane wasn't placed. If `reason` starts with `unasked below`, you have two ways forward: open the pane from a command or a button, or run Claude Code in a wider terminal. Other reasons call for other fixes. One that starts with `no-surface`, for example, means nothing is attached to draw on.